A plugin synchronized from Git can hold both `Read.md` and `read.md`, and the content scan of the Claude Plugins API can refuse that archive. Paths that match except for Unicode normalization, or except for trailing dots and spaces, cause the same trouble, as does highly repetitive content. Renaming one of the two clashing files clears a path conflict. Scanning the unchanged archive again does not help: edit the files, then store them as a new version. The version reports this failure as `content_scan.status` `errored` with the reason `scan_invalid_archive` (hyphenated under the `ce-plugins-2026-09-01` beta).